Task budgets are a Claude API feature in which a supported model sees a budget and paces its work to it. The feature has a beta header and a list of supported models. Both can be found at `https://platform.claude.com/docs/en/build-with-claude/task-budgets.md`, together with an account of what a task budget counts and what happens once it runs out.